# A reused backup name and a stray error

A small studio runs game-testing agents on self-hosted Claude Managed Agents. Its upgrade script always writes the database backup to one fixed file name. Tonight the script also printed an error partway through, though a file did appear on disk.

Both habits conflict with how the upgrade backup works. The backup is encrypted with the `age` tool, and `age` overwrites existing files. A reused name therefore replaces an earlier backup, so each backup needs an unused file name. The standard pattern is `cma_server-<old-version>.dump.age`, filled in with the old release's number.

The error matters more than the file's presence. Any error during the backup means the result isn't usable. The studio should fix the cause and make the backup again before continuing, since the upgrade's database migration can't be undone and a rollback might require a restore. Testing the backup afterward is an optional way to confirm that it loads.